**Q: I already have a GitHub token with write access. I figure it's fine for the Daily brief agent, since it will ask me before changing anything, won't it?**

It won't ask. The README for the Daily brief quickstart in anthropics/claude-quickstarts warns: "Keep it read-only: the agent runs every GitHub tool without asking." What the quickstart calls for is a GitHub fine-grained personal access token with read-only access to the repositories you want the brief to cover. The token needs two permissions, Contents: read and Pull requests: read. You can create one at `https://github.com/settings/personal-access-tokens/new`. Use that read-only token in place of your write-capable one when you set up this Claude Managed Agents project.